A parking-garage operator wants an agent to read occupancy counts from the gate vendor's API, which needs a token and has no MCP server. The developer is looking for a way to grant access without handing the agent the token itself.

Claude Managed Agents offers two routes for a non-MCP API or CLI. The first is a vault `environment_variable` credential: the agent's shell sees an opaque placeholder, and the real secret is substituted at egress. This is the first-class choice for cloud environments, but self-hosted sandboxes do not yet support it.

The second route is a custom tool executed host-side, meant for cases where the vault credential doesn't fit. The agent emits `agent.custom_tool_use`, and when the call is allowed, the operator's orchestrator (the process reading the event stream) makes the request with its own credentials and answers with `user.custom_tool_result`. In a cloud environment, the operator checks the vault option first.